A museum's collections team is building two automations: one has Claude fill in a web-based loan form, the other has it operate a desktop cataloguing program. Their developer tried to cut the cached prefix partway through each tool bundle, marking only the members used most often inside their per-member settings.

Both automations hit the same rule. On the Claude API, browser use (the web form) and computer use (the desktop program) are toolsets, and a toolset's members load as one definition. There is no position between members for a prompt caching breakpoint to occupy, so `cache_control` isn't accepted inside a member's `configs` entry.

Move the marker up to the toolset entry:

```json
"cache_control": { "type": "ephemeral" }
```

Placed there, the breakpoint lands after the toolset's whole definition, and the cached prefix covers the tool definitions from the first one through that point.